A lab that wants every member to run the same pipeline on separate datasets can package it once as a plugin. When the goal is instead to let colleagues inspect results and continue the work, the analysis itself can be shared, whether it's new or a project brought over from the old desktop app. Both options belong to Claude Science in Claude (beta) on Team and Enterprise, where they may depend on an admin enabling them and on what the organization has available.